`CMA_remember_user_preferences.ipynb` is the Claude Managed Agents notebook in anthropics/claude-cookbooks that teaches memory stores. Its example is a shopping agent that learns a customer's preferences in one session and recalls them in the next. The notebook covers `memory_stores.create` and the `resources` attachment with per-attachment `instructions`. It shows how to inspect and seed memories from your own application, and how to combine a per-customer read-write store with a brand-wide read-only store.